**Grouping Claude Tag rule events into a history**

*Which key ties one domain entry's events together? Matching on hosts breaks whenever the hosts get edited.*

Use `rule_id`. Successive Activity Feed events about the same Claude Tag proxy rule carry the same `rule_id`. Because `ccr_agent_proxy_rule_created` and `ccr_agent_proxy_rule_updated` each describe the domain entry after the change, the previous event with that `rule_id` is your "before" picture, and the differences between the two are what changed.

Expect some gaps. The feed records nothing for changes made before the Compliance API was first turned on or while it's off, so an earlier event may be missing. Comparing events also won't reveal edits to path pattern or path prefix text. The Claude Tag API is in beta and available only to Claude Enterprise organizations.